A staff engineer needs to split a large monolith module into three services. She begins each request with "don't change anything yet, just tell me how you'd do it," because she wants to judge the approach before code moves.

Plan mode (settings key `plan`) in the **Code** tab of Claude Desktop (Claude Code) builds that step in. Claude reads files and runs commands to explore the project, then proposes a plan before starting the work. The recommended flow for a complex task is:

1. Start the session in **Plan**, using the mode selector under the prompt box or **Permission mode** in the **+** menu.
2. Review and approve the plan.
3. Switch to **Accept edits** or **Manual** to carry it out.

Choosing Plan applies to the current session only, so she picks it again for the next big task.